Plain tool results that carry no state marker already say that the call is over. On the Claude Messages API, a `tool_result` block lacking both `is_error` and `status` is final, so as a first result it leaves no room for late results, whatever its text says. In the vocabulary of async tools (Claude Opus 4.8 and newer), that block equals `status: "completed"`. An error reported with `is_error: true` has a counterpart too, which is `status: "failed"`. Never put both fields on one block.